**Q: Is it true that a command sandboxed by srt on Windows can see file names in `%LOCALAPPDATA%` folders that aren't on the readable list?**

Yes. Under the profile read grant of the Anthropic Sandbox Runtime's Windows alpha, sandboxed commands can list the names of files and folders directly inside every child of `%LOCALAPPDATA%` and of `%LOCALAPPDATA%\Microsoft`, including children that the grant's list does not name. They cannot read those items.

The cause is the exclusions. An application may keep an embedded browser profile in such a directory, so an excluded path could lie beneath it. The grant treats the directory as a container, even when unlisted, so that the deny on that exclusion can be reached.